**I was about to write a retry loop around my Claude calls because I figured the PHP SDK gives up on the first failure. Do I need one?**

The Anthropic PHP SDK already retries certain errors. By default it tries again up to two times, which makes three attempts in all. These failures qualify:

- connection errors
- timeouts
- 408 Request Timeout
- 409 Conflict
- 429 Too Many Requests
- 5xx server errors

If you add your own loop, remember that each call inside it may already make three attempts against the Claude API. To change the count, the SDK has a `maxRetries` request option.